**We've gone all in on hooks in Claude Code and I love how predictable they are. Now I'm trying to move our release process and our debugging notes into hooks too, and it feels awkward. Am I forcing it?**

Yes, that content belongs in skills. A hook, which fires at a lifecycle event, suits actions that run identically every time. A skill is a markdown file of instructions or knowledge that Claude reads and applies, and it fits when Claude should decide how to carry out the steps, or when the content is knowledge and not a script.

Your release process works as a `/release` checklist skill, and your notes work as a debugging playbook. The same goes for an API style guide, multi-step tasks, and any workflow that needs reasoning.